**Lex and Claude: what happened to churn and cost?**

Both went down, according to Anthropic's case study on Lex, the AI-powered writing platform. After fully implementing Claude, Lex had a 20-30% reduction in monthly customer churn and a 50% decrease in cost. The cost figure is a comparison with a competitive model that Lex had used earlier. Founder Nathan Baschez put it this way: "A 50% reduction in cost from a competitive model we had previously used was helpful to the business!" He named cost as one of the considerations in choosing Claude.